If a Claude Managed Agents deployment starts ten sessions, all ten receive the same spending cap, applied to each session individually. The platform itself enforces that cap as a hard stop, and the only condition on model choice is that the model has a list price. The control is called a session budget, a dollar limit on the list cost of one session.